Zero data retention (ZDR) API requests also serve Enterprise Frontier Safeguards (EFS) onboarding in two places. The requests for downloading Anthropic's eligibility list are the same for ZDR and EFS, and so is the request that marks a user profile as eligible. For the profile itself, the Claude API offers a choice: create it if the customer has none and then mark it, or create and mark it in one request.